Rain is forecast, so a garden-automation agent on Claude Opus 5.5 should lose access to its sprinkler control and also hear a one-off note about the weather. The developer packs both into a single message marked to expire, and the Messages API answers:

```text
messages.3: a turn-scoped system message supports text blocks only (clear_at: 'next_user_message')
```

A turn-scoped system message (`clear_at: "next_user_message"`, beta header `mid-conversation-system-clear-at-2026-08-21`) stops rendering once a later user message exists, and it holds text alone: a string, or one or more `text` blocks. `tool_addition` and `tool_removal` blocks on it return a 400 error. `output_config` is rejected as well, with "output_config is not permitted on a turn-scoped system message". The fix is two messages. The weather note stays turn-scoped, while the `tool_removal` block (mid-conversation tool changes are also in beta) or any `output_config` goes in its own `role: "system"` message with no `clear_at`.